**Q: New here, sorry if this is obvious. I read that the Messages API is ZDR and HIPAA eligible, but which URL path is that actually about?**

The path is `/v1/messages`. It's the one endpoint named as applicable for the data handling statuses of the Claude Messages API. Two statuses attach to it. The first is zero data retention (ZDR), which is eligible for standard API calls that generate Claude responses, with restrictions that apply to Covered Models. The second is HIPAA, where the status is "Eligible" and no extra details are given. Since these Messages API statuses name only `/v1/messages`, don't read them as a statement about any other Claude Platform endpoint.